**Q: Authorized in the browser, back in the Claude add-in. What do I enter now?**

That depends on the provider your organization uses with Claude for Microsoft 365:

- **Gateway**: enter the token from your admin and select "Continue".
- **Foundry**: enter the API key from your admin and select "Continue".
- **Vertex AI**: enter the client ID and secret from your admin and select "Continue". Sign in with your work Google account on the page that opens, select "Copy sign-in code", and paste the code into the add-in.
- **Bedrock**: enter nothing, because the add-in uses your Microsoft work account.

Where Microsoft sign-in is set up and available for a gateway or Foundry, you need no token or key. If another Office app asks you to log in, repeat the login, authorize, and credential steps there.